`session.status_rescheduled` indicates that a Claude Managed Agents (beta) session met a transient error and is retrying automatically. Three sibling events cover the other states: `session.status_running` for active processing, `session.status_idle` for a finished task with the agent waiting for input, and `session.status_terminated` for a session ended by an unrecoverable error or by archiving. The idle event includes a `stop_reason`. Separately, `session.error` delivers a typed `error` object that has a `retry_status`.